**Q: I've been plotting `usage.input_tokens` per turn as my context size, and it drops now and then even though nothing was compacted or cleared. Isn't that field the whole prompt?**

It isn't. In a Claude API response, `usage.input_tokens` excludes cached tokens, so those dips are cache hits rather than context management. The total context size is the sum of uncached, cache-read and cache-created tokens. The Claude Cookbook context engineering notebook computes it this way in Python:

```python
u = response.usage
total_in = (
    u.input_tokens
    + (getattr(u, "cache_read_input_tokens", None) or 0)
    + (getattr(u, "cache_creation_input_tokens", None) or 0)
)
```

The `getattr(..., None) or 0` pattern counts a missing or empty value as 0. Plot `total_in` for each turn instead of `input_tokens` alone.